Before adding anything to Claude, an office administrator likes to write down what each add-on contains, so that colleagues know what they are getting. A coworker who is organizing a team outing has asked for the tours plugin from GetYourGuide, and the administrator needs to record its tools.

The answer is short. On its Claude marketplace page, the GetYourGuide plugin lists a single entry under the heading "Tools":

```
search_activities
```

No second tool appears on the page. The administrator can therefore note one tool, spelled in lowercase with an underscore, for the plugin whose tagline is "Book Tours & Activities". For the coworker's outing, `search_activities` is the only named tool that GetYourGuide's listing shows.